Months ago, a desktop engineer at a publishing house let editors move their chat history between machines, knowing that little else went along. Now an update of Claude Desktop on third-party (3P) is scheduled, and she asks whether her old decision still means the same thing.

It doesn't. Versions before 4.23118.0 export only sessions, their output files, and project names. If `enabled` (import) or `exportEnabled` (export) under `claudeAiImport` is already on, that setting extends to the other kinds of data, such as memory, project files, skills, and plugins, as soon as a user's app updates to 4.23118.0 or later. It extends to designs and slide decks at 18.19841.0 or later. With `enabled`, users can import that data, and with `exportEnabled` too, they can export it. To stop either one, she turns off that setting.